**Worked example: asking a Managed Agents session which skills it has**

A team runs an agent on `claude-sonnet-5-5` through the Claude Managed Agents beta with the Anthropic Python SDK. Skills, which are folders of task instructions led by a `SKILL.md`, can reach it by two routes: the Skills API, or the root `.claude/skills/` directory of a mounted GitHub repository. The second route works only on Anthropic-hosted `anthropic_cloud` environments.

The team starts with a session that mounts `anthropics/claude-cookbooks` and sends a question. Messages go to a session as `user.message` events holding text blocks:

```python
BETAS = ["managed-agents-2026-04-01"]

client.beta.sessions.events.send(
    session.id,
    events=[
        {
            "type": "user.message",
            "content": [{"type": "text", "text": "What skills are available to you in this repo?"}],
        }
    ],
    betas=BETAS,
)
```

The agent answers with `cookbook-audit` and the path of its `SKILL.md`. It does not search the filesystem first, because the repository was scanned when the session started and the result is already in its system prompt.

Next, suppose the agent has an organization skill named `verify` from the Skills API, and the session mounts the team's own repository, which also has a `verify` skill. Both mechanisms operate on one session, so the agent's list contains skills of both kinds. The shared name is permitted: the two `verify` skills show up at different paths, and the model chooses between them according to the request.

Finally, suppose the session mounts a second repository that also ships `verify`. Neither repository's copy hides the other. Both are announced, and their distinct mount paths tell them apart.